**Q: A reply on my message thread stopped early. When I resume it, does it reuse the auth and other arguments of the original call? I also want to add one header.**

With `resumption` enabled on a message thread (beta) in the Anthropic Python SDK, the arguments of the stopped call carry over to the resume, credentials included. They stay in effect unless you pass new ones or replace them with `thread.update()`. One argument is excluded: the stopped call's `fallback_credit_token` doesn't carry over.

Take care with that header. New `extra_headers` replace all the earlier ones, `Authorization` included, so pass the full set again along with your addition. Keep other changes small as well, because the API rejects a resume that changes most request fields.